Which Claude Platform feature suits an agent that should summarize open support tickets at the end of every workday? The task recurs at times that a cron schedule can express, and each occurrence needs a session for the agent to work in. Claude Managed Agents, a beta product, covers this with a scheduled deployment: the agent runs on the recurring cron schedule, and a session is created every time the schedule fires. A developer sets one up through CreateDeployment, `POST /v1/deployments`.